# Decision guide: reading responses from the Zoom Team Chat chatbot example

The chatbot setup example in the Zoom plugin (`partner-built/zoom-plugin` in the GitHub repository anthropics/knowledge-work-plugins) answers Zoom's webhook requests, the HTTP calls that report events, from `routes/webhook.js`. The status code that it returns indicates where to look when something goes wrong.

**If the response is 401,** the handler caught an error with "signature" in its message and returned `{ error: 'Invalid webhook signature' }`. The example's troubleshooting advice is to verify that `ZOOM_VERIFICATION_TOKEN` matches Zoom Marketplace.

**If the response is 500,** some other error was caught, and its message is in the body:

```javascript
if (error.message.includes('signature')) {
  return res.status(401).json({ error: 'Invalid webhook signature' });
}

return res.status(500).json({ error: error.message });
```

**If the response is 200 but no chat reply appears,** check which event arrived. The handler recognizes five: `endpoint.url_validation` for the URL check, `bot_installed`, `bot_notification` for slash commands and direct messages, `interactive_message_actions` for button clicks, and `app_deauthorized` for an uninstall. The install and uninstall cases just log `payload.accountId` and return success. Any other event is logged as "Unsupported event:" and also gets 200 with `{ success: true }`.

**If the event was a command or a click,** read the server console. `handleBotNotification` and `handleButtonClick` send `res.status(200).json({ success: true })` right away and do their processing afterward, asynchronously, inside a try/catch. An error at that point is logged and leaves the response as sent, so a 200 does not show that the reply message was delivered.